# Decision guide: matching a Zoom Video SDK Linux symptom to a likely cause

The partner-built Zoom plugin in Anthropic's knowledge-work-plugins repository includes a Video SDK Linux 5-Minute Preflight Runbook (`skills/video-sdk/linux/RUNBOOK.md`), intended for use before deep debugging. Its fast decision tree pairs three symptoms with likely causes.

| Symptom | Likely cause, according to the runbook |
|---|---|
| The join fails immediately | An invalid or expired token, or a session field mismatch |
| Media state is stuck | A listener binding or order issue, or a permission or device problem |
| Behavior is inconsistent after an update | A version mismatch between the wrapper and the native SDK |

**If the join fails at once,** review the runbook's credential requirements. The token in question is a session JWT, and the backend should generate it. The SDK Key and Secret, which are the Video SDK app credentials, belong on the server side. The session fields are `sessionName`, `userName` and role type, and all of them should be resolved before joining.

**If media state is stuck,** look at how listeners are bound and ordered, and at permissions and devices. The runbook's rules for event and state handling are also worth checking here. Participant state should be keyed by user/session IDs. Subscribe and unsubscribe transitions should be reconciled for video, audio and share streams. Reconnect events and device-change events should be handled as first-class state transitions.

**If trouble began after an update,** compare the wrapper's version with the native SDK's version.